Before planning a tool-using Claude project in Ruby, a team should know what the language does and doesn't have. The Agent SDK cannot be part of the plan, as no Ruby version is available yet. The Claude API itself is supported, and so is a tool runner, with the caveat that it is a beta feature called as `client.beta.messages.tool_runner()`. Both come from the same package, the `anthropic` gem.